To settle which matter a DMCA notice belongs to, a user of Anthropic's ip-legal plugin has two possible answers: run `/ip-legal:matter-workspace switch <slug>`, or say `practice-level`. Claude raises the question only if the practice profile's `## Matter workspaces` setting is enabled and there is no active matter. With `Enabled` set to `✗`, the step is skipped altogether. This check is one of the instructions in `/ip-legal:takedown`, the takedown skill in the anthropics/claude-for-legal repository.